**I'm new to webhooks. How does my Inference hooks server know a request really came from Anthropic? I looked for a header by its exact name and sometimes got nothing.**

Anthropic signs Inference hooks requests, a Claude Enterprise feature, following the Standard Webhooks specification. Three headers carry what you need: `webhook-id`, `webhook-timestamp` and `webhook-signature`.

The failed lookup may be a casing issue. Anthropic sends the names in lowercase, but a proxy in front of your AI security server is free to change their case. Make the lookup case-insensitive, as in this Python snippet, where `headers` is a dict of the incoming headers:

```python
lowercased = {name.lower(): value for name, value in headers.items()}
message_id = lowercased["webhook-id"]
timestamp = lowercased["webhook-timestamp"]
signatures = lowercased["webhook-signature"]
```

Those three values feed the signature check.